**We rotated the connect token on our Helm-deployed Claude Enterprise MCP tunnel last week and the old one is revoked. A later chart change went badly. Any earlier revision is a safe rollback target, right?**

No. After an Owner revokes the old connect token, don't roll back to a revision that names an old connect token Secret. That Secret held the revoked token, and an install of the tunnel stack disconnects when its token is revoked. The replacement procedure also has you delete the old Secret after revocation, so it may be gone.

The Secret's name is set in `tunnel.connectTokenSecret` in `values.yaml`. Check that value in the revision you're considering and confirm that it names the new Secret. The same rule covers installs managed with Argo CD or `kubectl apply`, including Kustomize.